Several admins at a retail chain have edited roles over the past months, and Daniel is no longer sure what each role allows. He is about to switch on a Claude Code feature in the company's Claude Enterprise account, and he worries that more people will receive it than he intends.

Admin settings give him a check first. Anthropic's claude.com changelog says that turning on either Claude Code cloud sessions or Remote Control in admin settings asks for confirmation and lists the custom roles that have that permission. Both features are permissions in Enterprise custom roles, and the list exists "so you can see who gets access before it happens."

When Daniel turns on Remote Control, he reads the listed roles before he confirms. The same confirmation and list appear when he turns on cloud sessions. If a role he did not expect shows up, he can edit that custom role in admin settings.